Anthropic's article "Don't let infrastructure slow down your agent build" offers questions that show how far an agent is from production-ready. Can it read realistic data without touching prod? Does a test case run twice, a week apart, get identical inputs? Does switching from eval to production change the agent? Can someone besides its author start a full evaluation run? Can a failed case's transcript be opened and its agent version named? Others cover an approved deployment place with a reviewed network policy, experts knowing how many test cases to write and by when, written security and compliance requirements, and each live system's agent traffic capacity.